Checking a spreadsheet for inaccurate formulas, errors and common mistakes can be limited to a selected range, widened to a single sheet, or applied to the entire model, where it takes in financial-model integrity checks such as whether the balance sheet balances. Within GL Reconciler, the general ledger reconciliation plugin in the Claude marketplace, this kind of audit is the job of the audit-xls skill.